**`[]BetaContentBlockUnion`: how to read it**

`[]BetaContentBlockUnion` is the type of `Content` on the `*BetaMessage` that `RunToCompletion` returns in the Anthropic Go SDK's beta tool runner. Each element is a union of block kinds, narrowed with a type switch on `AsAny()`:

```go
for _, block := range message.Content {
    switch block := block.AsAny().(type) {
    case anthropic.BetaTextBlock:
        fmt.Println(block.Text)
    }
}
```

Watch the name in the `case` line. It has to be `anthropic.BetaTextBlock`, because the non-beta `TextBlock` is the wrong type for this content.